**`rbac_group_default` in Claude Code managed settings**

`rbac_group_default` is the path, in the Claude API's beta Organization endpoints, for the default Claude Code managed settings. In `rbac_groups` mode, these are the settings received by members who belong to no RBAC (role-based access control) Group in `rbac_group_order`. `GET` retrieves the default. `POST` sets or replaces it, or clears it with `null`.

```
GET  /v1/organizations/claude_code/managed_settings/rbac_group_default
POST /v1/organizations/claude_code/managed_settings/rbac_group_default
```